**Q: When someone types `/compact` into my TypeScript Agent SDK app, can I tell from the result that a command handled the turn rather than the agent?**

You can, on Agent SDK v0.3.268 or later. The success arm of `SDKResultMessage` (`type: "result"`, `subtype: "success"`) has an optional `local_command` field. It names the command that the turn dispatched when that command completed the turn without entering the agent loop, as `/compact` does.

The field holds the name only, and the arguments are never included, so keep your own copy of the input if you need them. It is absent on every turn that entered the agent loop and on sends that ran no command.

```typescript
if (message.type === "result" && message.subtype === "success") {
  if (message.local_command !== undefined) {
    console.log("command turn:", message.local_command);
  }
}
```